**Order matters when halting PR Steward's in-progress work**

Stopping PR Steward on pull requests it has already taken up involves two actions, and the recommended sequence is label removal followed by turning the feature off on the **Claude Ship** page. The reverse order works as well, with one exception: where a GitHub organization is linked to multiple Claude organizations, clearing labels after the shutdown can't be relied on to stop it. The label to take off each affected pull request is `claude-pr-steward-watching`.